Amazon Bedrock, Foundry, and console-managed Microsoft sign-ins each store credentials that Claude for M365 renews automatically. A Bedrock sign-in stores the user's Entra ID token and sign-in name, plus short-lived AWS credentials. A Foundry sign-in through Microsoft Entra ID stores a short-lived Entra ID access token for the resource that the manifest's Entra scope names. A Microsoft sign-in managed from the Enterprise Admin Console stores a short-lived Entra ID token for the gateway or Foundry resource, and Microsoft's sign-in library keeps that sign-in's tokens only in memory.